A design-brief summarizer sold to interior design studios is adding a premium plan with zero data retention (ZDR). Its traffic runs on Claude Models on Google Cloud (Anthropic managed), with a second deployment on Claude Platform on AWS. The product manager has searched the codebase for a switch and found none.

The step she is missing is an agreement. For ZDR for end customers, meaning the studios that the product attributes requests to through user profiles, you accept the **Platform Zero Data Retention terms**. You do so in the Verification Portal. This holds for both platforms that the company uses: Claude Models on Google Cloud (Anthropic managed) and Claude Platform on AWS.

A company offering ZDR to end customers should also plan how to separate traffic with its Anthropic account team before it links anything.